Anthropic's internal coding benchmark reports four configurations over 134 repository tasks on Claude Managed Agents, run October 21 to 23, 2026. Claude Opus 5.5 alone at `medium` effort, its default, passed 72.1% of attempts at $4.78 USD per attempt. With Claude Haiku 5.5 subagents at `medium` and no added prompt, it passed 68.8% at $3.35 USD. With those subagents and a 113-word delegation prompt as the orchestrator's system prompt, it passed 67.9% at $3.27 USD. Alone at `low`, it passed 63.0% at $1.84 USD. Costs are list-price token costs without session runtime.